`--aws-sigv4` is the curl option that signs a List Workspace Rate Limits request on Claude Platform on AWS, taking the place of an Anthropic API key. Its argument holds the AWS region and the service name `aws-external-anthropic`. The companion option `--user` supplies the AWS access key ID and secret access key, joined by a colon:

```bash
--aws-sigv4 "aws:amz:$AWS_REGION:aws-external-anthropic" \
--user "$AWS_ACCESS_KEY_ID:$AWS_SECRET_ACCESS_KEY"
```

These two options handle SigV4 signing for the `GET` request that returns the workspace's rate limits.